An ID-related `404` from the Claude Tag API has three explanations. The ID may name something that wasn't found. It may name something that isn't your organization's. Or it may be the ID of a Slack Enterprise Grid workspace that hasn't been set up yet. The offending ID can sit in the request's path, body or query. This API is a beta, and only Claude Enterprise organizations have it.